A freelance translator keeps client deadlines on one calendar and her children's school pickups on another, and her weeks keep filling up before she has set aside hours for the translation itself. She already uses Claude and wonders whether something can help her manage her time from inside it.

Reclaim.ai is listed in the Claude marketplace under the description "Advanced scheduling for personal and work calendars". According to that listing, it brings intelligent time management directly into Claude and helps people plan, protect and optimize their schedule. Covering both personal and work calendars fits her case, since her commitments are split across the two. To start, she opens the Reclaim.ai page in the Claude marketplace and uses its "Add to Claude" link, which opens in a new tab.